**Our human moderators want a readable summary, not raw JSON. What does Anthropic's batch example show for each flagged comment?**

It prints three things: the original comment, the violated categories joined with `", "`, and the explanation. In the Python example, `batch_moderate_messages` sends the `user_comments` list to `claude-haiku-4-5-20251001` in one call and returns the parsed JSON, stored as `response_obj`. The report loop walks through the `"violations"` list:

```python
response_obj = batch_moderate_messages(user_comments, unsafe_categories)

for violation in response_obj["violations"]:
    print(f"""Comment: {user_comments[violation["id"]]}
Violated Categories: {", ".join(violation["categories"])}
Explanation: {violation["explanation"]}
""")
```

The comment text comes from your own list, because each `id` is the message's position in the batch.